Seeing a competitor's screen next to the team's current frame is useful when scoring rivals against usability heuristics, and in Claude Cowork the Figma connector makes that side-by-side comparison possible. Once the teardown is scored, a team may want it on a board for a competitive workshop. Claude can place it there through the Miro connector. A connector is what the user adds to let Claude work with a given tool.